# Operator questions: maintaining the egress gateway in self-hosted Claude Managed Agents

The egress gateway is the `cma-egress` proxy that limits sandboxes to listed hosts and inserts the secrets of environment variable credentials into their requests.

**I added a host to `egress.allowed_hostnames`. Is that enough?**
No, the change has to be applied. Docker Compose deployments run `docker compose up -d`. Kubernetes deployments follow the procedure for applying a change to the settings file.

**A service expects its key in a custom header. What do I change?**
The gateway fills in only `Authorization` by default. Name the extra header in `egress.swap_header_names`, and include `Authorization` in the same list. The Compose stack uses the `.env` variable `CMA_EGRESS__SWAP_HEADER_NAMES` instead. Headers are the only place where a value is inserted. URLs and bodies never receive one.

**I deleted `egress-ca.key` after installing on Kubernetes. Can I still renew the certificate?**
Yes. Renewal reruns the entire install step that creates the certificate authority and the gateway key, and both are generated again. Wait until no session is running, and append `--dry-run=client -o yaml | kubectl apply -f -` to all four lines that run `kubectl create`. One of them becomes:

```bash
kubectl -n cma create secret tls cma-egress-ca --cert=egress-ca.crt --key=egress-ca.key --dry-run=client -o yaml | kubectl apply -f -
```

**What comes after the renewal commands?**
Two restarts follow. The servers, in the `cma-server` namespace, are selected by label, and the gateway, in the `cma` namespace, is selected by deployment name:

```bash
kubectl -n cma-server rollout restart deployment -l anthropic.com/role=server
kubectl -n cma rollout restart deployment/cma-egress
```